**Reacting to settings edits in Claude Code with a hook**

Some settings changes in Claude Code trigger a hook and others don't. Editing a settings file directly, for example `.claude/settings.json` in a project, causes the hook to fire. An organization's managed settings delivered through MDM or the claude.ai console do not, so a hook can't be relied on to notice those updates. The hook with this behavior is called `ConfigChange`.